A pet-shelter website uses Claude to write adoption profiles, and its backend knows two outcomes: an error means "try again", and anything else gets published. That design misses a signal that the Claude Messages API supplies on every successful call.

An error means the request failed to process. A successful response is a different case: it always carries a `stop_reason` field, which tells the application why Claude stopped generating. Success alone doesn't show that a profile is complete, since a cut-off reply is also a successful response.

The backend should keep its error handling and add a second check on `stop_reason`, choosing among four actions: use the output as-is, continue the conversation, retry, or fall back to another model. For instance, `end_turn` means the profile can be used, `max_tokens` calls for a higher limit or a continuation, and `refusal` points to a retry on a fallback model.